JAKALA accesses Claude through whichever surface matches a given client's infrastructure: Claude on Amazon Bedrock, Claude on Google Cloud Agent Platform, or the Claude Platform directly with the API. In Anthropic's case study, JAKALA's Marco Di Dio Roccazzella explained that most of its enterprise clients had already settled their AI procurement, security review, and data-governance frameworks around AWS or GCP. Going through Bedrock or Google's Agent Platform meant inheriting those controls, which in regulated verticals, he said, "collapsed a process that historically took months into weeks."